**A genealogist choosing a scan resolution**

Ines is scanning old family letters so that Claude can help transcribe them. Her scanner software offers everything from a 400-pixel preview to a 10,000-pixel archival image, and she has been sending the tiny previews because they save quickly.

Image uploads in Claude have both a ceiling and a recommended floor. In a chat, an image can measure up to 8000x8000 pixels, so the 10,000-pixel archival scan is over the limit. For best results, images should be 1000x1000 pixels or bigger, and small or low-resolution ones are best avoided where possible. That rules out the 400-pixel previews as a good choice.

A scan between those sizes, say 3000 pixels on each side, meets the recommendation and stays within the chat limit.